After a merger, a moving-quote startup plans to open its AWS account to a second engineering team, which will bring along its own automation roles. That account owns the S3 bucket created by the Terraform file for Enterprise Frontier Safeguards (EFS) on Claude Platform, so two things need checking.

The first is reach. Anyone in the account who can create IAM roles, or who has wide S3 and KMS rights, can read transcripts, review files and file metadata, delete files and cut off Anthropic's access. Weigh that before sharing.

The second is naming. The bucket policy refuses IAM roles whose names start with `anthropic-efs-`, except pathless roles in the same account named with that prefix, the bucket's 20-character digest and a hyphen. Any company role needing the bucket, including the one running Terraform, must keep `anthropic-efs-` out of its name and path.